An investigator working with outside counsel has two jobs this week. He must pull up particular documents, and he must give the team a higher-level picture of the data set. He wants to know which tools Claude would have for each.

In the Claude marketplace listing for Epiq Discover, the tools for the Epiq Discover eDiscovery platform, seven names relate to this work. Three deal with individual documents: `get_document`, `get_document_history` and `download_document`. Four deal with analysis and reports: `analyze_domains`, `assess_data`, `export_data_assessment` and `generate_report`. The listing's capabilities in these areas are document retrieval (metadata, text, markup) and history, email-domain analysis and flagging, Early Data Assessment, and reports. The stated workflow has him resolve the project first with `list_projects` and `set_active_project`, and results are scoped to his permissions.